# Worked example: tracing a bug in an unfamiliar repository with Claude Code

Priya has joined a team whose checkout service calculates the wrong shipping total. She has never read this code, so she opens Claude Code in the repository and asks it to find where shipping costs are computed.

**What Claude Code starts with.** It has access to a system prompt, meaning the standing instructions it works under, and to a series of tools. It uses those tools to navigate a codebase on command.

**Finding the code.** To answer Priya, Claude Code needs to understand how shipping is handled. It uses its search tool to look through the codebase, then reads files on command to see the logic. If Priya's next question concerns a different part of the project, such as discounts, the same method applies: a search, followed by reading files.

**Working with version control.** The project lives in a git repository. Claude Code supports git operations, so Priya can ask it to handle the version control side of the fix as well.

**Reaching beyond the repository.** Priya's team also uses an observability platform, a system for watching how the service behaves while it runs. Claude Code can integrate with platforms of that kind, as it can with CI/CD (automated build and delivery pipelines) and version control. It connects to various platforms via MCP servers, where MCP is an open standard and a server is the piece that links Claude Code to a given platform. An MCP server is therefore the route Priya would look into for that connection.